**Quick sanity check: Anthropic's list of linked accounts shows Google Cloud projects as numbers. So the number is what I enter for the next project I link?**

No, enter the project ID. Anthropic's Verification Portal uses the two Google Cloud identifiers at different moments. When you click **Link account** and select Google Cloud, it needs the project ID, not the project number. Once the project is linked, the portal lists it by its project number instead of the ID that you entered.

This means the identifier on display differs from the one you typed, and that difference is expected. To confirm that the link succeeded, check that the status on the account's page is **Linked**.